**Someone on my team claims you can't limit which sites Claude visits, or run shell commands, when billing goes through Google Cloud. Is the tool set really that thin?**

Your teammate is mistaken about Claude Models on Google Cloud (Anthropic managed). Web domain restrictions are supported, and the bash tool is available. Ten kinds of tools come without a beta label: bash, text editor, code execution, computer use, browser use, memory, tool search, web search, web fetch and custom tools, with async tools included under custom tools. Dynamic filtering works with web search and with web fetch.

The advisor tool is also available, but in beta. To confirm that your model supports a given tool, check **Availability** on that tool's documentation page.